The Claude SDK and the CLI both look up `ANTHROPIC_API_KEY` automatically. Whatever Developer API key that environment variable contains is the secret they pick up for calling the Claude API. Setting the variable is therefore how you hand them the key, for instance in the current shell session:

```bash
export ANTHROPIC_API_KEY="sk-ant-..."
```